Getting the signing secret to a Rust webhook handler for Claude Managed Agents (beta) takes two steps, and both come before any delivery is verified. First, the secret goes into the process environment. Second, the client is built with `Client::from_env()`, the constructor that reads the secret for later calls such as this one:

```rust
let event = client.beta().webhooks().verify(&body, &headers)?;
```

The environment variable that `Client::from_env()` looks at for the secret is named `ANTHROPIC_WEBHOOK_SIGNING_KEY`.